**Checklist for generated.tf before applying an import**

*I ran `terraform plan -generate-config-out=generated.tf` for a batch of Anthropic resources. I thought the file was ready to apply as is. A colleague says it has gaps. What gaps?*

Your colleague is right. With the Anthropic Terraform provider, you add three kinds of values by hand:

* **Secrets** can't be imported. Put them in the write-only arguments, whose names end in `_wo`, of vault credentials and of a deployment's GitHub repository.
* **Skill files** can't be imported either. They belong in each skill's `file` blocks.
* **URLs** are sensitive, so they're generated as `null`. Fill them in for each agent's `mcp_servers`, and for vault credentials' `mcp_server_url` and `token_endpoint`.

Add them in `generated.tf`, check with `terraform plan`, and then run `terraform apply`.